**I figured I'd build my Zoom integration first and sort out which kind of OAuth it uses at the end. Is that how the Zoom plugin for Claude suggests doing it?**

The plugin recommends the opposite order. Its `general` skill has a preflight runbook, `skills/general/RUNBOOK.md` in Anthropic's knowledge-work-plugins repository, and the credentials step says to validate the OAuth model selection before implementation. The choice it names is between User OAuth and Server-to-Server OAuth. That step also asks that the required scopes, the permissions the app is authorized for, be documented in each use-case. So by the time implementation starts, the auth model should already be checked, and every use-case should state which scopes it needs.